Where did the traversal begin, where did it stop, how much did it collect, when did it happen, and which request closed it out? An integration that exports from Anthropic's Compliance API should be able to answer those five questions for every run in order to attest that the run is complete. The answers to log are, in order, the starting cursor, the terminal `last_id`, the count of exported records, the run timestamp, and the `request-id` belonging to the last page fetched.